The account team is on a call with a staffing agency whose developer builds an internal job-description drafter on Claude Platform on AWS. To speed up enrollment in a beta, he is about to say, "Just mark our current organization as handling no health data." The agency already holds a Business Associate Agreement (BAA) with Anthropic and a Legacy Zero Data Retention (ZDR) arrangement.

He should not make that request. For Enterprise Frontier Safeguards (EFS), in beta, a company with both a BAA and Legacy ZDR uses EFS in a new organization. It doesn't confirm that its current organization is free of protected health information (PHI), and the warning covers both routes: answering the Verification Portal's prompts and asking through the Anthropic account team. The right step is to put the drafter's EFS traffic in a new organization.